**The cold-start interview in the Commercial Counsel Plugin**

The Commercial Counsel Plugin, named `commercial-legal` in Anthropic's GitHub repository anthropics/claude-for-legal, handles in-house commercial contract work such as vendor agreement review and NDA triage. Before any of that work, a skill called cold-start-interview learns the team's practice and records it. Its description calls it the only skill that should run on a fresh install.

The record it produces is the team practice profile, a living document saved at `~/.claude/plugins/config/claude-for-legal/commercial-legal/CLAUDE.md`. Every other skill in the plugin reads this file before it does anything. The skill tells Claude to create the parent directories if they are absent and to use the lawyer's own words where possible.

Its stated aim is to learn how this particular team does commercial contracts, as opposed to how they are done in the abstract. The lawyer should come away feeling that they onboarded "a sharp new paralegal who asked exactly the right questions." They should never see a YAML config file. What they get is a document about their team that they can edit in plain English.

The team's answers are not the only input. The skill also has Claude read recently signed agreements, extract the playbook positions those agreements actually reflect, and note deltas between the positions the team states and what it signed.

Several situations call for the interview: the first use of the plugin, a profile file that is missing or still holds template placeholders, or a user saying "set up the plugin", "configure commercial contracts", "onboard me" or "let's get started".